Mei's support team keeps written procedures, each with a few templates attached, for handling refunds and shipping complaints. She emails these files to colleagues who paste them into their assistants, even though everyone already connects to the team's Model Context Protocol (MCP) server.

Skills over MCP addresses this. It is an official MCP extension, identifier `io.modelcontextprotocol/skills`, that lets a client discover skills and read their instructions and supporting files. With the procedures offered as skills, a supporting client can find them and read both the instructions and the templates over MCP. The extension is opt-in: the team's server and each colleague's client must both declare support in the `extensions` field of their capabilities. Mei checks the community-maintained MCP Extension Support Matrix first, since some clients, such as ChatGPT and Cherry Studio, are listed with partial support.